**I assumed that going through Google Cloud gets me only basic message calls. Do I lose batches and file uploads?**

Not on Claude Models on Google Cloud (Anthropic managed), the offering where Anthropic runs the Claude API and Google Cloud handles access and billing. Both the Messages API and the Models API are there, and so are batch processing and the Files API.

You also get token counting and message streaming, including fine-grained tool streaming. For working with content, the offering has PDF support, vision (images), citations, search results and multilingual support. Fast mode and data residency are available too. None of these is marked beta on this offering. Whether a particular model supports one of them is shown under **Availability** on that feature's page.